Whenever a dog-grooming salon's booking agent confirms an appointment, it writes a row to the calendar database and emails the pet owner. The developer, who built the agent on Claude, needs to run fifty test conversations and has been tempted to fake the whole app to avoid sending fifty emails.

The claude-api skill's eval workflow has a narrower stubbing fallback. The eval runner calls a thin test-mode wrapper around the app's real entry point, and that wrapper mocks only the dependencies that touch production: database writes, outbound emails and other external side effects. Everything else stays real. For the salon, the calendar write and the email sender become mocks, while prompt assembly, tool wiring, retry logic and the call to Claude run as they do in production. The eval can then repeat safely and still measure the agent that customers use.